Priya has just cloned a teammate's Express service that calls Zoom on behalf of the whole company account, and it won't start because she doesn't know which settings it expects. The service follows "S2S OAuth with Redis Caching (Production Pattern)", an example in the oauth skill of the partner-built Zoom plugin in the anthropics/knowledge-work-plugins repository. S2S stands for Server-to-Server OAuth.

That example reads five variables from a `.env` file, loaded through `dotenv`. Three identify the Zoom app when it requests a token, one tells the app where its Redis cache lives, and one sets the port the server listens on:

```bash
# .env
ZOOM_ACCOUNT_ID=your_account_id
ZOOM_CLIENT_ID=your_client_id
ZOOM_CLIENT_SECRET=your_client_secret
REDIS_URL=redis://YOUR_REDIS_HOST:6379
PORT=8080
```

Priya replaces the placeholder values with her own account ID, client ID, client secret and Redis host.